Moving a mid-conversation effort change from the Claude API to Amazon Bedrock's InvokeModel API means moving the beta value as well. On the Claude API, `mid-conversation-output-config-2026-07-01` travels as a beta header. On Amazon Bedrock (`bedrock-runtime`), the same string belongs inside the request body, as an entry in an array. That array, which enables the per-message effort beta for supported models such as Claude Opus 5.5 and Claude Sonnet 5.6, is named `anthropic_beta`:

```json
"anthropic_beta": ["mid-conversation-output-config-2026-07-01"]
```